Posting AI insights into a Zoom meeting's chat is not possible on every release, since the Zoom plugin's Meeting SDK Linux guide says that just some SDK versions support in-meeting chat. A bot therefore guards the send call. It confirms that it actually received a controller, confirms that sending is allowed, and then sends the message:

```cpp
if (chat_ctrl) {
    if (chat_ctrl->CanSendChat()) {
        chat_ctrl->SendChatTo("AI detected action item: ...");
    }
}
```

The `chat_ctrl` pointer comes from `meeting_service->GetMeetingChatController()`.